**My report is due and I never ran my three best latency changes together on the final Claude model. Can I list the projected total as a result?**

A projection doesn't count as a result. In a measured latency search for a Claude API workload, a stack of changes counts only once that exact configuration has been measured: that model, effort and thinking setting with those three changes switched on together. Your separate numbers each came from a comparison with the baseline, the current setup. Changes interact, so their individual effects needn't add up to the whole gain, and a change measured on one Claude model is only an estimate on another. Run the stack on the eval before it appears among your results.